**Q: When Zoom sends back a Server-to-Server token, `expires_in` is in seconds, correct? And what else comes with it?**

Correct. The authentication-flows guide in the partner-built Zoom plugin (Anthropic's knowledge-work-plugins repository) shows `expires_in` as 3600, which is the 1-hour token lifetime in seconds. Its sample response is this JSON:

```json
{
  "access_token": "eyJhbGciOiJIUzI1NiJ9...",
  "token_type": "bearer",
  "expires_in": 3600,
  "scope": "meeting:read meeting:write user:read",
  "api_url": "https://api.zoom.us"
}
```

Five fields appear. `access_token` is the token itself, and `token_type` is "bearer". `scope` is one string of scopes separated by spaces, not an array. `api_url` is "https://api.zoom.us".